**I'm curious about the "before" picture. How did Anthropic's Adam Ward keep sales informed prior to building his Claude Code digest, and why did he give it up?**

Ward, a field marketer at Anthropic, held a 15-minute stand-up with the sales team on Monday mornings. He spent Sunday evenings collating updates from across the business into slides, presented them live in the meeting, and shared the deck in Slack. By his account, two things went wrong as the team grew and he began supporting multiple sales teams. The slide routine couldn't keep up, and the updates became less useful because he no longer had time to pick out the opportunities that were right for each team. He also said that with access to Claude, the process felt overly manual.